**Viewing and changing a workspace's rate limits in TypeScript**

Changing one rate limit on a workspace starts from that limit's own ID. Although the POST path `/v1/organizations/workspaces/{workspace_id}/rate_limits/{rate_limit_id}` holds two IDs, the Anthropic TypeScript SDK expects the rate limit ID in first position, and the call yields a `BetaWorkspaceRateLimit`. Seeing a workspace's limits starts from the workspace ID instead: a GET on `/v1/organizations/workspaces/{workspace_id}/rate_limits` yields a `BetaWorkspaceRateLimitsPageCursor`. These are the beta methods `update` and `list` of `client.beta.organization.workspaces.rateLimits`.

```ts
// rate limit ID first
client.beta.organization.workspaces.rateLimits.update(rateLimitID, { ...params })
// workspace ID first
client.beta.organization.workspaces.rateLimits.list(workspaceID, { ...params })
```